**Evaluation file format in mcp-builder**

Anthropic's mcp-builder skill (anthropics/skills on GitHub) has Claude save the evaluation of an MCP (Model Context Protocol) server as an XML file. The root element is `evaluation`. It contains `qa_pair` elements, and each of those holds a `question` and an `answer`. The skill's example is:

```xml
<evaluation>
  <qa_pair>
    <question>Find discussions about AI model launches with animal codenames. One model needed a specific safety designation that uses the format ASL-X. What number X was being determined for the model named after a spotted wild cat?</question>
    <answer>3</answer>
  </qa_pair>
<!-- More qa_pairs... -->
</evaluation>
```